Can an app on the Claude API stream Claude's unedited reasoning to the screen word for word? Not through the `display` setting: none of its values gives back raw thinking. What a thinking block carries is a condensed version, produced by a separate model that works from the complete thinking and retains the main ideas. That condensed text is what appears progressively in Anthropic's example "Streaming thinking summaries", so an interface built on it should label the text as a summary rather than a transcript.